# Retry, act, or call the account team? Triage for EFS customer-owned storage

Some situations in retiring or moving a customer-owned bucket for Enterprise Frontier Safeguards (EFS, in beta) need only patience, and others need a person at Anthropic. The External Storage mentioned below is Anthropic's record of your bucket. Unless noted, the cases concern Amazon S3 and the Admin API.

## Retry

- **A 503 error on deleting a `draining` bucket's External Storage.** Nothing changed. Try again later.
- **A 400 error with `external_storage_in_use`, and `status.removal_started` is `true`.** You find that field by getting the External Storage. The removal can no longer be undone. Send the delete again every few minutes; success can take about 30 minutes.

## Act yourself

- **The same 400 error, but `status.removal_started` is `false`.** Read the error's message, which says what to do.
- **The status has been `draining` since the last detach.** Time won't clear it. Either attach the bucket again or delete its External Storage, and keep the bucket and Anthropic's access until the delete finishes.

## Contact your Anthropic account team

- **The repeated delete is still refused after an hour.**
- **You can't delete the External Storage.** Have this conversation before you remove Anthropic's access.
- **You deleted the bucket's CloudFormation stack and want to use the bucket again.** The stack is `anthropic-storage-<RoleDigest>`, or `anthropic-storage-<organization ID>` with fixed role names. Deleting it kept the bucket and its key, but redeploying the template doesn't bring Anthropic's access back. Ask before you select the bucket.
- **You use Google Cloud Storage and want to move to a new bucket.** Anthropic limits the number of buckets, so talk to the team first.